# Migration memo: an `AnthropicBedrock` service that still uses Text Completions

**Problem.** The service calls `client.completions.create()` on an `AnthropicBedrock` client and is moving to `anthropic` Python SDK 1.x. Text Completions, the older single-string prompt API at `/v1/complete`, is removed in 1.x, and the removal covers `AnthropicBedrock` too. The `Completion` types and the constants `anthropic.HUMAN_PROMPT` and `anthropic.AI_PROMPT` are gone with it. Every call has to be ported to `client.messages.create()`.

**Prompt structure.** The current prompt packs instructions and a conversation into one string:

```python
prompt = (
    "Answer in one sentence."
    f"{HUMAN_PROMPT} Name a red fruit.{AI_PROMPT} A cherry."
    f"{HUMAN_PROMPT} Name a yellow one.{AI_PROMPT}"
)
```

Instruction text placed before the first `HUMAN_PROMPT` moves to `system=`. The alternating turns become alternating `user` and `assistant` messages:

```python
message = client.messages.create(
    model=model,
    max_tokens=256,
    system="Answer in one sentence.",
    messages=[
        {"role": "user", "content": "Name a red fruit."},
        {"role": "assistant", "content": "A cherry."},
        {"role": "user", "content": "Name a yellow one."},
    ],
)
```

**Request parameters.** `max_tokens_to_sample=` is renamed `max_tokens=`. Calls that pass `stop_sequences=` keep that argument exactly as it is. `messages.create()` in 1.x does not accept `temperature`, `top_p` or `top_k` as arguments, and passing one is a `TypeError`.

**Branches on `stop_reason`.** Checks for `"stop_sequence"` and `"max_tokens"` remain valid after the port. A reply that finishes normally reports `"end_turn"`, a value that is new relative to Text Completions, so code that branches on `stop_reason` needs a case for it.

**Model.** Completions-era code usually pins a retired model (`claude-2.x`, `claude-instant-*`), which returns a 404 whatever the SDK version. The `model` variable above must name a model that is still served.